Skipping the console wizard is possible when making an AWS KMS key for Claude's customer-managed encryption keys (CMEK). Once the CMEK key policy is saved as `key-policy.json`, the AWS CLI needs a region, a description, a key usage and that file. With `us-east-2` filled in as the region, the call looks like this:

```bash
aws kms create-key \
  --region us-east-2 \
  --description "Anthropic CMEK" \
  --key-usage ENCRYPT_DECRYPT \
  --policy file://key-policy.json
```

The subcommand doing the work is `aws kms create-key`.